`events/stream` is push delivery in the MCP Events extension, which exists on the 2026-07-28 protocol and later. It is a long-lived subscription, while each MCP Inspector CLI run connects, invokes one request, prints the result and exits. It is therefore not a one-shot `--method` of the CLI. Push delivery goes through mcpdo, the connection client that keeps a connection open between commands:

```bash
mcpdo events/stream
```